**Q: Two gaps kept us from adopting Claude Managed Agents: no built-in recurring runs, and thread webhooks we couldn't tie to a thread. Were those addressed?**

Both were, on June 9, 2026. For recurring runs, Claude Managed Agents added scheduled deployments, which run sessions on a cron schedule. You no longer had to manage a scheduler of your own to start them.

For the webhooks, the `session.thread_*` events began including a `session_thread_id` field. It identifies the multiagent thread that triggered the event, so when a session has several threads, your handler can read that field to attribute each event to the right one.